`outlook_send_mail`, `outlook_forward_mail`, and `outlook_send_draft` are the email-sending write tools in Claude's Microsoft 365 connector. The first sends an email as the user, the second forwards an existing message, and the third sends an existing draft. All three require the `Mail.Send` permission on a work or school account, and they are exposed when the organization enables write tools. None of the connector's write tools supports attachments: sending, forwarding, and drafting all reject a message that has one.